An IT help desk's shared inbox is an acceptable destination for member questions about seats and access in a Claude Team or Enterprise organization, but a link to a help desk web page is not. The value must be an email address, and one without accented or non-Latin characters. These rules govern the Email field that a Primary Owner or Owner fills in when setting the internal help contact.